**Pointing a certificate resource at a different tunnel**

Tunnel IDs look like `tnl_...`, and a CA certificate managed by the Anthropic Terraform provider names its tunnel by such an ID. Editing that ID is never an in-place update: the existing certificate resource is destroyed and a new one is created. The argument in question is `tunnel_id` of `anthropic_beta_tunnel_certificate`, commonly filled from a tunnel resource with `tunnel_id = anthropic_beta_tunnel.example_beta_tunnel.id`.